**Q: Two practical things before I try launch-your-agent: how do files get in and out of the agent, and how does it learn anything over time?**

Files move through the Files API at `/v1/files`, which the launch-your-agent skill uses for upload, listing with `?scope_id=`, and download. It serves three purposes in the skill: eval cases, inputs that the founder has on hand, and retrieving a Claude Managed Agent's outputs. Learning is set up separately, through memory stores. The skill creates a store with `POST /v1/memory_stores` and attaches it through the session's `resources[]`. In the build kit, file handling appears as `evals/` inputs and output-fetch lines in `LAUNCH.md`, while memory appears in the build sheet and as seed calls in `LAUNCH.md`.